**Connecting a `*.ghe.com` organization to Claude Tag**

*Q: Our GitHub lives on a `ghe.com` subdomain, the cloud offering with data residency. It's still GitHub's cloud, so I assume I set it up for Claude Tag like any github.com organization?*

That assumption doesn't hold. For Claude Tag, organizations on `*.ghe.com`, which is GitHub Enterprise Cloud with Data Residency, are registered the same way as a GitHub Enterprise Server host. Follow the Enterprise Server route, whose setup is shared with Claude Code and described in the Claude Code GitHub Enterprise Server guide. Registering a GitHub Enterprise host with your Claude organization isn't fully self-serve, so bring in your account team if the guide doesn't take you to the end.